**If I put someone in a "Restricted" group as well as their usual one, the stricter role wins, right?**

No, it works the other way. On Claude Enterprise plans, permissions from multiple custom roles are additive: a member in several groups receives the union of everything those groups' roles grant. A feature granted by any one role is available to the member, so a "Restricted" role with Claude Code switched off can't cancel a second role that has it switched on. To keep a feature from someone, make sure none of their custom roles grants it. Mobile app restrictions are the exception. If any one of a member's custom roles restricts mobile apps, that restriction applies to the member.